One audience mapper or two? For each client scope of an MCP server in a Keycloak realm that accepts grants from self-hosted Claude Managed Agents, the count depends on whether the realm has a client for token introspection. The first **Audience** mapper is always present and carries the MCP server's URL as **Included Custom Audience**. The second exists only alongside an introspection client, which it names under **Included Client Audience**. In both cases, the client scope also has **Include in token scope** enabled.